Before promising end customers zero data retention in a promptable offering built on the Claude API, check two things with your Anthropic account team: whether a prerequisite applies to the models you offer, and the deadline for setting up user profiles, which identify each customer's requests. Standard data retention carries no such prerequisite on any model. The prerequisite, which holds for certain models only, is the ZDR terms.